# How to move Claude Code to the stable channel without a downgrade

Claude Code's `"stable"` release channel serves a version that is typically about a week old. If you select it, either with **Auto-update channel** in `/config` or with `"autoUpdatesChannel": "stable"` in `settings.json`, a native installation can step back to a version older than yours. The safeguard is `minimumVersion`. Background auto-updates and `claude update` won't install anything below that number, so setting it to your running version prevents the downgrade.

## Option 1: have Claude Code fill in the number

1. Open `/config` in Claude Code.
2. Switch **Auto-update channel** to stable.
3. Select the option to stay on your current version.

Claude Code records your current version as the minimum. If you later return to latest through `/config`, it clears that minimum.

## Option 2: type the number yourself

1. Check the version in your shell:

   ```bash
   claude --version
   ```

2. Take the number at the start of the output.
3. Use that number for `minimumVersion`, and set `autoUpdatesChannel` to `"stable"` in the same edit.

For an installation on 2.1.323, `~/.claude/settings.json` looks like this:

```json
{
  "autoUpdatesChannel": "stable",
  "minimumVersion": "2.1.323"
}
```

## What to expect

That installation remains on 2.1.323 until the stable channel offers something newer. The pin applies only to what updates may install. It is not a startup check, so it doesn't prevent Claude Code from launching.